**Who can report spend per claude.ai project**

Before building a job that bills departments for their claude.ai projects, check that your organization qualifies. It has to be on Claude Enterprise, and it needs access to project tags, which are key-and-value labels such as `cost_code` set to `CC-4410`. When both are true, it can use grouping by project and grouping by project tag in the Usage and Cost Analytics API. Keep in mind that the feature you'd be depending on is still in beta.